**Q: Am I right that Public Holdings has market data tools, including something specifically for bonds?**

That is right. Among the tools of Public Holdings, the connector that brings a Public investment portfolio into Claude, `get_bond_details` is the one named for bonds. It sits alongside four others for instruments and market data: `get_all_instruments`, `get_instrument`, `get_quotes` and `get_price_history`. Market data is also part of the connector's tagline in the Claude marketplace, "View your Public portfolio, market data and preflight trades," and bonds are one of the four asset classes it covers, together with equities, options and crypto.